Marisol builds an internal assistant for a furniture retailer on the Claude API. Store staff keep asking it whether an item is in stock, and her workaround is to paste a database export into the prompt every morning. By noon the numbers are wrong.

Tool use in the Claude API fits this job. Claude can't check a database, a file or project management software by itself. It relies on tools, which give it access to external data and actions. A tool is a function that the developer defines and exposes to Claude. Marisol writes a stock lookup function, describes what it does and which inputs it takes, such as a product name, and includes that description in her request. Claude then decides when to call it, so a question about stock leads to a request for the lookup. Her own code runs the function and sends back the current count.